**Gateway logs show connections more than a minute after our pause request. I believed a pause severed the network instantly. Self-hosted Claude Managed Agents.**

Network access winds down over a short period instead. After a pause, the egress gateway can go on sending credentials for 1 minute, and it can keep connections for 2 minutes, so the entries in your logs can fall inside the normal window. Git transfers that pass through the server stop faster, within about 10 seconds.

If those delays are too long for the incident you're handling, stop the sandbox. That ends its Git transfers and its gateway traffic sooner than waiting for the limits to pass.